Running a room with an audience on iOS, in the Zoom plugin's description, involves several pieces: controls for hosts and moderators, audience visibility rules, a queue for raised hands, a participant list driven by events, and highlights on speakers. The partner-built Zoom plugin for Claude, in Anthropic's knowledge-work-plugins GitHub repository, groups these features under the Zoom Video SDK scenario it names "premium creator rooms."